**Why isn't page=2 the way to get the second page of roles?**

I assumed the `page` parameter on the Claude API's role listing was a page number, so I planned to loop 1, 2, 3. A teammate says that's wrong.

**Answer:** Your teammate is right. List RBAC Roles (`GET /v1/organizations/rbac_roles`, in the beta organization API for Claude Enterprise organizations only) uses cursor pagination. The optional `page` query parameter is a string that takes the `next_page` token from the previous response. Omit it on the first request, then pass along the token you received:

```bash
curl "https://api.anthropic.com/v1/organizations/rbac_roles?page=eyJjdXJzb3IiOiAicmJhY19yb2xlXzAxIn0" \
    -H 'anthropic-version: 2026-10-21' \
    -H "Authorization: Bearer $ANTHROPIC_API_KEY"
```